No percentage and no confidence scale should accompany a severity estimate from Claude in an oncall investigation. What goes with the estimate is a single fact, the one that would shift the level higher or lower. The level itself is offered as a guess and uses the names the organization already has for its severities. These instructions come from the `incident-investigate` checklists in the claude-tag-oncall plugin.